In a design review at a parking-meter payments company, someone asks what happens if the live feed from the agent cuts out halfway through a deploy. The team's script is adapted from the Python client in the Claude Managed Agents async tools tutorial (Managed Agents is in beta), and its core is one loop:

```python
with client.beta.sessions.events.stream(session_id) as stream:
    send_message("Deploy main to staging.")
    for event in stream:
        ...
```

That feed is the session's event stream. The tutorial program leaves the loop on purpose in two cases: a `session.status_idle` event whose stop reason isn't `requires_action`, and `session.status_terminated`. It has no code for a stream that stops before either one arrives.

An early end of the stream is one of the failures that Anthropic tells you to handle before using this client in your own application. The team has to write that handling itself, and Anthropic's guide to managing a session with async tools covers reconnecting.